**Q: I assumed self-hosted Claude Managed Agents was something I could switch on myself in the Claude Console. I can't find it. Am I missing a toggle?**

Access to self-hosted Claude Managed Agents comes by request, and you make that request through your Anthropic account team. Contact them to ask for it.

Check one thing first: you may already belong to a Claude Console organization that has access. In that case, sign in to the Claude Console at https://platform.claude.com and switch to that organization.

The same route applies if your goal is workload authorization grants, the beta feature that lets a self-hosted server obtain an OAuth access token for each agent. Grants are part of self-hosted Claude Managed Agents, so access to the self-hosted product comes first.